Structured feedback on a design's usability, visual hierarchy, consistency and accessibility is available from any of three inputs: a description in words, a screenshot or a Figma link. Teams that connect the Figma MCP, the integration linking Claude to Figma, gain the ability to have designs pulled in directly. The slash command that delivers this review belongs to the Design plugin in `anthropics/knowledge-work-plugins`:

```
/critique
```